Claude Enterprise MCP tunnels have a set of sign-in troubleshooting entries, which you search by symptom. They apply when an OAuth test fails: you connected the tunneled MCP server's connector in claude.ai, signed in at the authorization server and approved access, but the connector doesn't show as connected. Note what you observed during the attempt, then find the entry that matches that symptom. The test itself must be run on a device that can reach the authorization endpoint.